**Before, during and after: the timeline of a dependency audit on Claude Managed Agents**

A dependency audit of a GitHub repository touches the platform at three moments. Setup is shown in Python and retrieval in TypeScript, both through the SDK's `client.beta` namespace.

*Before the run.* The agent's `tools` list, passed to `client.beta.agents.create`, can hold two toolsets together: the built-in `agent_toolset_20260401`, and an `mcp_toolset` that points at a GitHub MCP server declared in `mcp_servers`. The code to audit is mounted through one entry in the session's `resources` list:

```python
{
    "type": "github_repository",
    "url": "https://github.com/owner/repo",
    "authorization_token": os.environ["GITHUB_TOKEN"],
    "checkout": {"type": "branch", "name": "main"},
}
```

This entry reads its token from an environment variable and selects the `main` branch. If the audit also needs a loose input, such as a list of approved package versions, the Files API supplies the inbound route: the developer uploads the file for use as a session resource.

*During the run.* The repository has been cloned into the container before the agent begins execution. The audit report should be saved under `/mnt/session/outputs/`, the directory whose files the Files API lets a developer download.

*After the run.* The same API now serves the outbound direction. A listing filtered by `scope_id` covers what this session wrote to the outputs directory, and each listed file is fetched by its ID:

```ts
await client.beta.files.list({ scope_id, betas: ["managed-agents-2026-04-01"] });
await client.beta.files.download(id);
```

The listing call carries the `managed-agents-2026-04-01` beta value, and the download call is repeated once per file, returning a `Response` each time.